**Q: Am I right that if I hook Sybill up to Claude, the answers about my deals draw on actual call transcripts and not just whatever is in our CRM?**

Yes, that matches what Sybill's Claude marketplace listing claims. According to the listing, once Sybill is connected to Claude you can ask anything about your sales conversations, deals and pipeline, and the answers are grounded in four kinds of material. Real call transcripts are the first. The others are AI-generated summaries, MEDDIC scores (MEDDIC is a framework for qualifying sales deals) and data from your CRM, the customer relationship management system. CRM data is therefore one input among four in Sybill's description, alongside the record of what was said on the calls.